**Public HTTPS tunnels for local custom connectors**

A public HTTPS tunnel makes a `localhost` MCP server reachable as a Claude custom connector, which is needed because Claude reaches custom connectors from Anthropic's infrastructure. Either command opens one:

```bash
cloudflared tunnel --url http://localhost:3000
ngrok http 3000
```

The tunnel should stay up only while testing. It exposes the local server publicly, and in the example Express server for lazy authentication (sign-in deferred until a protected tool is called), `/authorize`, `/token` and `isTokenValid()` are stubs that treat anyone as signed in.